The core quality checks for an Agent Skill, a package of instructions that Claude reads from `SKILL.md`, include four points about how the content is written. The Skill should hold no time-sensitive information, unless that information is confined to an "old patterns" section. Terminology should be consistent throughout. Examples should be concrete, not abstract. Workflows should be laid out with clear steps. Authors verify each of these before sharing the Skill.